**Can I turn off just the write tool for my agent? And if the toolset's default says something different, which one wins?**

Yes, and the per-tool setting wins. In Managed Agents on the Claude API, add an override for `write` to the `configs` array of the `agent_toolset_20260401` entry, which configures the built-in tools, and set `enabled` to false. That field decides whether the tool is enabled and available to Claude, and it takes precedence over the `default_config` setting. It is optional and accepts a boolean or null.

```json
{
  "type": "agent_toolset_20260401",
  "configs": [
    {"name": "write", "enabled": false}
  ]
}
```

Put this entry in `tools` on your `POST /v1/agents` request, along with the beta header `anthropic-beta: managed-agents-2026-04-01`.